**Where should logs go in a Java MCP server?**

Send them to stderr or to files. The best practice for a Java Model Context Protocol (MCP) server has two parts: use a logging library that writes to one of those destinations, and make sure that no logging library configured in the application will write to standard output (stdout). The second part deserves a real check of your configuration, because on a STDIO-based server any write to stdout corrupts the JSON-RPC messages and breaks the server. HTTP-based servers are the exception: standard output logging is fine there, because it doesn't interfere with HTTP responses.